Claude Opus 5.5 was the model that Auto, the Claude Enterprise model router, assigned to multi-step or high-stakes work at its December 14, 2026 launch. Anthropic's examples of such work were data analysis, and strategy and planning. The assignment describes the router as it stood at launch: Anthropic said that how Auto matches models to tasks may change over time.